Claude Sonnet 5.5 set to `{"type": "between_tools"}` and Claude Opus 5 set to `{"type": "disabled"}` receive identical wording from the Claude API when effort is `xhigh` or `max`. The effort errors describe both setups with the words "thinking is disabled". The exit that those errors offer is also common to both: omit the `thinking` field, or give it the value `{"type": "adaptive"}`. Either choice yields adaptive thinking, which is what the errors mean when they say "enable thinking".